**How do I know the LBO workbook Claude built has no broken formulas?**

The lbo-model skill, part of the model-builder plugin in Anthropic's financial-services repository on GitHub, gives Claude a validation step to run once an LBO (Leveraged Buyout) model is complete:

```bash
python /mnt/skills/public/xlsx/recalc.py model.xlsx
```

The run must return success with zero errors. It is the first item on the skill's post-completion verification checklist. After it come checks on section balancing, operating projections, the balance sheet and cash flow where they exist, supporting and debt schedules, returns, sensitivity tables, formatting and logical sanity.